**Folder list edits that leave the count unchanged**

Swapping one folder for another, or making a folder read-only, alters an organization's Claude Desktop folder lists without altering how many folders they hold. Equal before and after counts in the Compliance API activity feed therefore do not show that nothing was edited. These lists belong to the option "Allow only the folders on the list", found under "Allow workspace folders". A change to them is recorded as a `claude_desktop_allowed_folders_changed` update (`ClaudeDesktopAllowedFoldersChanged`) from `GET /v1/compliance/activities`.